Most of Hamid's numbers come from LSEG and S&P Global. As a credit analyst who works in Cowork, he exports figures from those services, saves them as files, and hands them to Claude one batch at a time.

The financial services plugin repository has a more direct route. Besides the core financial analysis plugin and its add-ons, it includes partner-built plugins from LSEG and S&P Global, which bring those companies' financial data and analytics directly into Cowork. Hamid adds `https://github.com/anthropics/financial-services` as a marketplace in Cowork and browses the available plugins there. Separately, the financial analysis core plugin, which should be installed first, includes MCP connectors to data providers, and both LSEG and S&P Global are among them. Access to those connectors may require a separate subscription or API key from the provider.